When a PDF is hosted at a web address, a Claude Messages API request can name that address instead of carrying base64 data or a Files API `file_id`. The Python SDK call below asks for a summary with citations enabled, and it identifies the PDF through a `source` of type `url`:

```python
client = anthropic.Anthropic()

response = client.messages.create(
    model="claude-opus-5-6",
    max_tokens=1024,
    messages=[
        {
            "role": "user",
            "content": [
                {
                    "type": "document",
                    "source": {
                        "type": "url",
                        "url": "https://assets.anthropic.com/m/1cd9d098ac3e6467/original/Claude-3-Model-Card-October-Addendum.pdf",
                    },
                    "citations": {"enabled": True},
                },
                {"type": "text", "text": "Summarize this document."},
            ],
        }
    ],
)
```